**Q: Hi! Trying to understand encryption for EFS on Google Cloud. What happens if we skip the key, and what are the steps if we want our own?**

Skipping it is fine: an Enterprise Frontier Safeguards (EFS, beta) workspace without a customer-managed key uses an Anthropic-managed key.

To use your own on Claude Models on Google Cloud (Anthropic managed), customer-managed keys must be turned on for your organization. Then:

1. Create the key in Google Cloud KMS. Make it a different key from the one that gets created along with your bucket.
2. Open the Claude Console's Data retention page and select **Organization** at the top.
3. Register the key with Anthropic under **Encryption keys**.

Attaching the key to a workspace is a separate, later step, and it is permanent.